For months, a print shop's script has had Claude Haiku 4.5 load jobs into a desktop imposition program. The shop is moving to Microsoft Foundry (hosted on Azure), and its developer hopes the move will let him drop an extra header from each request.

The header stays. The computer use tool, through which Claude takes screenshots and works the mouse and keyboard, is in beta for Claude Haiku 4.5 on every platform that lists it, and it always requires `computer-use-2025-01-24`. The matching tool version is `computer_20250124`, called through the Messages API.

Claude Haiku 4.5 is also the only beta model for computer use on Microsoft Foundry (hosted on Azure), so Claude Opus 4.7 or Claude Sonnet 4.6 is no alternative there. If the shop wants to leave beta status behind on that platform, Claude Haiku 5.5 is among the models listed as available.